The `/authorize` endpoint of a connector's authorization server has specific checks to run when it identifies Claude through a Client ID Metadata Document (CIMD), where `client_id` is an HTTPS URL. It should fetch that URL and confirm that the `client_id` field inside the document equals the URL. It should then compare the requested `redirect_uri` exactly with the document's `redirect_uris`. Loopback URIs such as `http://127.0.0.1/…`, `http://[::1]/…`, and `http://localhost/…` are the exception and are matched with the port ignored. Optionally, the endpoint can require non-loopback `redirect_uris` to share the origin of the `client_id` URL.